**Q: What's the minimum we need in place to identify our agents?**

At the Foundation tier, the minimum viable security level in Anthropic's guide "Zero Trust for AI Agents", agent identity verification calls for a unique cryptographic identifier for each agent instance. The implementation has three parts. First, assign persistent agent IDs that are backed by cryptographic material and are not just labels. Second, track each agent's lifecycle from creation through retirement. Third, make the IDs appear in all logs and access requests. The guide requires the cryptographic backing so that identity forgery is actually hard; it regards unique identifiers alone as a labeling exercise.